**Can sandboxed commands skip the auto mode classifier in Claude Code?**

A sandboxed Bash command can bypass classifier review on Claude Code versions earlier than v2.1.345. The classifier belongs to auto mode, a permission mode, and the commands that can skip it are the ones approved by the auto-allow sandbox mode. Starting with v2.1.345, the behavior is different: while auto mode is in use, the auto-allow sandbox mode approves no commands.